Nadia, a data journalist, moved her Ubuntu desktop from the self-contained Claude Desktop build back to the regular one. Weeks later she notices that the app no longer upgrades on its own.

The offline package of Claude Desktop on third-party (3P) for Linux turns off unattended upgrades for Claude Desktop. After a switch to the standard package, three steps turn them back on:

1. If `CLAUDE_DESKTOP_ADD_REPO` was set in `/etc/default/claude-desktop`, remove that line.
2. Delete the entry for Anthropic's apt repository that was added for the switch, and have the package write its own entry and the setting for unattended upgrades:

```bash
sudo rm -f /etc/apt/sources.list.d/claude-desktop.list /etc/apt/sources.list.d/claude-desktop.sources /etc/apt/sources.list.d/claude-desktop-updates.sources && sudo dpkg-reconfigure claude-desktop
```

3. Check that the file `/etc/apt/apt.conf.d/50claude-desktop` exists.